Staging releases worked on Hana's laptop, where Claude Code paused for her confirmation, but the same step was refused in the pipeline every time.

The pause came from a `PreToolUse` hook, a script that runs before a tool call and can allow, ask, or deny. In a non-interactive run nobody can answer an ask, so Claude Code denies the call. The gate needs a separate rule for the pipeline on `main`, where the approved merge is the approval:

```bash
mcp__deploy-staging__release)
  [ "$GITHUB_REF" = "refs/heads/main" ] && decide allow "pipeline release from main"
  decide ask "This ships $version to staging. Approve only if you own this release." ;;
```

This is one branch of the script's `case` on the tool name, and `decide` is its helper that prints the decision JSON and exits 0. An engineer could set `GITHUB_REF` by hand in their own session, but that skips only the prompt they would have answered themselves.